**It's been ages since anyone touched our project tags, so "check back later" can't be the answer. Why would a report still show an outdated or empty tag?**

Once a recent change is ruled out, three causes are left to check for Claude's project tags (in beta, set through the Admin API):

1. **Timing of the usage.** The usage happened before the tag was set.
2. **No project.** The usage isn't associated with a project at all.
3. **An upgrade.** The project was upgraded.

Go through the affected usage with those three questions: when did it occur relative to the tag, which project does it belong to, and has that project been upgraded? Waiting and checking the report again is the right step only when the tag was changed recently.